A finance controller at a furniture manufacturer is drafting next quarter's software forecast. He needs to know whether the billing model changes now that chat and project work share one tool, and whether newer models cost more or less to run.

Claude Enterprise pricing stays usage-based with the unified Claude experience, which combines Claude chat and Claude Cowork. On model costs, Anthropic said in October 2026 that the newest Claude models are more efficient than their predecessors. Billed through usage, Claude Opus 5.5 costs 40% less to run than Claude Opus 5 on typical workloads, and Claude Sonnet 5.5 costs up to 30% less than Claude Sonnet 5 for most work. He should keep in mind that, depending on the task, agentic work can use more tokens than a quick chat.